**Our agent runs headless on the Claude Agent SDK. Can I make it refuse anything that would prompt, without my `canUseTool` callback being invoked?**

Use the `dontAsk` permission mode. A call that would otherwise show a permission prompt is denied, and `canUseTool`, the callback that normally decides calls needing approval, is never called for it. Allow rules keep working, so most calls that match one still run. In TypeScript:

```typescript
const options = {
  allowedTools: ["Read", "Glob", "Grep"],
  permissionMode: "dontAsk" as const
};
```

Keep two limits in mind. A mod you installed can still approve some of the calls that `dontAsk` would deny. Also, an allow rule covers most matching calls and not all of them; reads from network paths, for example, aren't approved by those entries.